A developer choosing among Claude models may need the exact current model ID, the size of a model's context window, its price, or how its latency compares with that of the others. One Claude Platform docs page brings these together for every Claude model. Fetch `https://platform.claude.com/docs/en/about-claude/models/overview.md`, the page known as Models Overview.